Three jobs fall to a prompt that asks Claude for a spec: direct it to the intent, state which constraints apply, and insist that concerns be flagged. Instructions such as "Read the attached intent.md", "Apply the skills available to you so the plan conforms to our brand guidelines, security policies and UX standards" and "Describe clearly any areas of concern, especially where you cannot satisfy contradicting policies" cover them. A product owner sends such a prompt in a session that has the organization's skills available and the request file intent.md attached. In Claude Academy's AI-native SDLC playbook, this is how spec.md gets produced.